**Our designers work in Figma. I believe that's the design tool Anthropic's product-management plugin includes a server for. Can you confirm?**

Confirmed. Figma is the MCP server that the product-management plugin, from the anthropics/knowledge-work-plugins repository, includes for its design category. In the plugin's files that category appears as `~~design`, a placeholder for whichever design tool the user has connected. Two other products are listed as options for the same category: Sketch and Adobe XD. Neither of those is an included server, so your Figma-based team happens to match the one that comes with the plugin, while Sketch and Adobe XD are the named alternatives.